**Q: Any dry run for plugin marketplaces on Claude Enterprise? I'd hate to connect one and only then learn the content is off.**

Yes. The Plugins API has two endpoints for checking marketplace content before you connect it:

```
POST /v1/organizations/plugin_marketplaces/validate_repository
POST /v1/organizations/plugin_marketplaces/validate_archive
```

As the names indicate, the first takes a repository as its subject and the second an archive. Both need an Enterprise Admin API key. Although they are `POST` requests, the `read:plugins` scope grants marketplace validation, so a read-only key can run the check.

Validating and connecting are separate steps. After the check, you create the marketplace and connect it to its repository in claude.ai, because the API does not offer those actions.